The generated-file endpoints of the Claude Compliance API, `/v1/compliance/apps/chats/generated-files/*`, accept every ID in a chat message's `generated_files` array. That array holds two ID forms, `claude_file_...` and `claude_gen_file_...`, and both work here, so send all of them to these endpoints for content or metadata. An ID in a form the endpoints do not take returns a 400 `invalid_request_error`, as with this chat ID:

```text
Invalid claude_gen_file_id format: 'claude_chat_01H5CWunD7RpVJ5bHa8RCkja'
```